**Telling the right people after a key is shut off**

Gabriel administers Claude API access for an architecture firm with several teams. When he permanently disables a key, he wants his script to note who created it and which workspace it was scoped to, instead of looking these up by hand.

Revoke API Key, the beta organization endpoint `POST /v1/organizations/api_keys/{api_key_id}/revoke`, returns those details in nested objects. This excerpt from the example response shows three:

```json
{
  "created_by": {
    "id": "user_01WxYzAbCdEfGhJkMnPqRsTu",
    "type": "user"
  },
  "principal": {
    "type": "user_actor",
    "user_id": "user_01WxYzAbCdEfGhJkMnPqRsTu"
  },
  "scope": {
    "type": "workspace",
    "workspace_id": "wrkspc_01AbCdEfGhJkLmNpQrStUvWx"
  }
}
```

The field names differ between objects. Gabriel reads `created_by.id` for the creator, `principal.user_id` for the principal and `scope.workspace_id` for the workspace. In this example, their `type` values are `"user"`, `"user_actor"` and `"workspace"` respectively.